Nobody at a science museum can say when the exhibit-guide agent's instructions last changed or who changed them. The configuration is edited through one-off API calls pasted from a chat thread, and the lone developer is considering writing her own sync tool.

Claude Managed Agents (beta) already has a recommended route for this. Most users should define their agents and environments as files kept in version control, then sync them with the Anthropic CLI:

```
ant apply
```

With the definitions in a repository, each edit to the guide becomes a commit that she can review and trace. The Managed Agents endpoints remain available, and they are the underlying API that both the CLI and the SDKs drive. Running `ant apply` and calling `client.beta.agents.update` from Python or TypeScript therefore work through the same API. Raw HTTP calls to these endpoints need the header `anthropic-beta: managed-agents-2026-04-01`.